Devon has just started teaching guitar lessons and has never had a website. He keeps seeing redesign tools that ask for an existing page, and assumes they are useless to someone starting from nothing. He does have a bookmarked page from a music school whose layout he admires.

That bookmark is enough for the Website Redesign & Landing Page Design plugin on the Claude marketplace. The listing speaks to people in his position directly: "No site yet? Link a page you like." Because the plugin works from a link, the link does not have to point to the user's own site. Devon can add the plugin to Claude and supply the address of the music school's page; the plugin's website-redesign component covers building a website like one the user links.